**Building Older and Newer buttons for a viewer on top of the Compliance API Activity Feed. What does each button send?**

The feed pages by cursor, a marker returned with each response that you send back to move through results. Because activities are sorted newest first, Older should send the current response's `last_id` as `after_id`, which fetches the next page. Newer should send `first_id` as `before_id`, which returns to the previous page. A request may set only one of the two.

When paging toward older entries, you've reached the end once `has_more` is `false`. Don't infer the end from row count, since a page can contain fewer than `limit` activities while `has_more` is still `true`.